**Q: Need per-person Claude Code cost data. We're on Claude Teams. Can I just call the Enterprise Analytics API?**

That API is the Enterprise plan's route. On the Teams plan, export the spend report CSV from org analytics instead; it lists token usage and estimated spend for each user and each model. On Team plans that report covers usage-credit spend and becomes visible once an Owner has switched usage credits on.

For organizations on the Enterprise plan, the Enterprise Analytics API delivers per-user usage and cost reports spanning Claude surfaces, Claude Code among them. A Primary Owner has to enable it and create the key before anyone can pull data from it.